An editor at a trade magazine is deciding whether her staff can use an AI tool as a first pass on contributors' claims. Before agreeing, she wants to know the order of work: what gets checked first, and what comes after.

The `/fact-check` command of the research agent in Anthropic's claude-agent-sdk-demos repository spells this out under the heading "Verification Process". It gives Claude five numbered steps. Claim decomposition comes first and splits the statement into checkable parts. Source search follows, gathering evidence for each part. Third is verification assessment, which assigns each part a verdict. Context analysis then asks what the claim leaves out. The fifth step, source quality evaluation, rates the sources themselves.

She can read all five steps in `research-agent/.claude/commands/fact-check.md` and compare them with her magazine's own checking routine.